**Q: I bookmarked some chats in Claude for Government Web and the links don't open them anymore. When I go to my agency's address I land on a portal instead. Where's the sign-in page for the web app?**

It was removed. Claude for Government release 2026.11.02.1 removed browser access to Claude for Government Web, and that removal included its sign-in page and saved links to chats, such as your bookmarks. In the same release, your agency's Claude for Government address was changed to open the web portal, so landing there is the expected result.